Ben, a front-end developer new to a large company, couldn't get Claude to work with his browser on his work laptop, although it ran fine at home. He reinstalled things twice before suspecting that the company had switched it off. The help desk asked him which policy he meant, and he had no name to give.

The `claude doctor` command can supply that name. Claude Code 2.1.353, released December 18, 2026, added a Claude in Chrome section to it. The section shows when your organization's policy disables Claude in Chrome, and it names the policy key.

```bash
claude doctor
```

Ben runs the command and reads the Claude in Chrome section. If policy is the cause, he copies the policy key into his ticket so the administrator knows which entry to look at.